anthropics/devcontainer-features, the GitHub repository of Dev Container Features that includes one for installing the Claude Code CLI, is licensed under the MIT License. Its README names the license in a closing section headed "License" and directs readers to the repository's LICENSE file for the details.